**Pointing a terminal at Claude on Amazon Bedrock**

Priya, a backend engineer at a logistics firm, already has working AWS credentials on her laptop. She wants to list her team's agents on Amazon Bedrock in `us-east-1` without writing her own request-signing script.

The `ant` CLI, the official command-line tool for the Claude Platform, handles this. Naming a region is what switches it to Bedrock. After that, `ant` sends its requests to Amazon Bedrock in that region and signs each one with her AWS credentials:

```sh
export ANTHROPIC_BEDROCK_REGION=us-east-1
ant beta:bedrock:agents list
```

If she would rather not export a variable, the `--bedrock-region` flag sets the same region. Other credentials, such as an `ANTHROPIC_API_KEY`, take precedence over the Bedrock setting, and `ant auth status` shows Priya which credentials are in use.